To change how many tokens Claude puts into an entire response, including the frequency and depth of its reasoning, a Claude API developer adjusts effort. The reasoning itself, done ahead of the answer, is called thinking. The two are related, since effort influences thinking, but their values differ. A developer who looks for `adaptive` among the effort levels will not find it, because it is a type of thinking.